**400, 404, 409, 413 and 422 in Java, PHP and Ruby**

Five client-side statuses from the Claude API map to SDK classes as shown here. Java and PHP use identical class names for them, although Java keeps its classes in `com.anthropic.errors` and PHP in `Anthropic\Core\Exceptions`. Ruby's are in the `Anthropic::Errors` module.

| Status | Java and PHP | Ruby |
| --- | --- | --- |
| 400 | `BadRequestException` | `BadRequestError` |
| 404 | `NotFoundException` | `NotFoundError` |
| 409 | `ConflictException` | `ConflictError` |
| 413 | `ContentTooLargeException` | `ContentTooLargeError` |
| 422 | `UnprocessableEntityException` | `UnprocessableEntityError` |